Anthony Maggio, Chief Product Officer at Runway, described a change in the kind of work creative teams accept in Anthropic's case study on Runway and its Claude-powered products. He said: "Teams are saying yes to the even more ambitious ideas, the ones that used to die in the planning meeting because nobody had the time or budget to make them." The remark accompanies the case study's account of outcomes from Runway Agent.